**Keeping your WSL2 networking mode while connecting Claude Code to a JetBrains IDE**

If you want Claude Code in WSL2 to reach a JetBrains IDE on Windows without changing how WSL2 networking is set up, you need your WSL2 subnet. Suppose the WSL shell reports `172.21.123.45` when you ask for its IP address:

```bash
hostname -I
```

Keep `172.21`, the first two segments, and follow them with `.0.0/16` to get `172.21.0.0/16`. That subnet goes into a Windows Firewall rule allowing WSL2 traffic. The firewall rule is the recommended remedy because it leaves the networking mode untouched.